Older integrations that target Claude 3-generation models lost access on Anthropic-operated platforms in early 2026, because requests to retired models fail. A deprecation on October 28, 2025 led to retirement on February 19, 2026 for `claude-3-7-sonnet-20250219`. That same retirement day applied, after a December 19, 2025 deprecation, to `claude-3-5-haiku-20241022`. April 20, 2026 was the retirement date of the model deprecated on February 19, 2026, `claude-3-haiku-20240307`.